How does a repository get in front of an agent in Claude Managed Agents, and what does the agent use for pull requests? The repository is mounted in the session's sandbox. For pull requests, the route is a different one: the GitHub MCP server. Both pieces come under a single feature, GitHub access, which covers reaching GitHub from a session.